**Structure of a `cli_api_auto_mode_server_check` line**

A `cli_api_auto_mode_server_check` line in the Claude Desktop diagnostic report records what happened with the model provider's Auto mode review on an LLM gateway deployment. Its `data` holds a `state`, a `switch`, and sometimes a `reason`. A `requested` line means that the session asked for the review, and the lines that follow it give the result. Each kind of line is written only once per session, so start a new session for every test. The report covers streamed responses only.